After Claude flagged serious problems in her payments refactor, Hana pushed again without addressing them and expected a new set of comments. The old result is still standing, and she can't tell what Claude is waiting for.

Code Review in Claude Code describes this state in the title of the **Claude Code Review** check run: **Code review not repeated — earlier findings still open**. That title means two things at once. Code Review kept the result of an earlier review after the latest push, and findings marked Important in that review are still open. Hana has two ways forward. She can push a fix for those findings. Or, if she wants a review anyway, she can post `@claude review` at the start of a new top-level comment, which requires write access to the repository.